Logging the text of an advisor's recommendation isn't possible when the requesting model is Claude Sonnet 5.6. With the beta advisor tool, the advice comes back in encrypted form, so code that tries to parse, print or display its wording has nothing readable to work with. The block that holds this encrypted advice in the Messages API response is called `advisor_redacted_result`.